**Why a hand-installed Claude Desktop still gets updates through apt**

Someone who installs the Claude desktop app on Linux (beta) from a downloaded file normally keeps receiving new versions through ordinary system package updates. The reason is that the `.deb` registers Anthropic's apt repository during installation and installs Anthropic's signing key too, at `/usr/share/keyrings/claude-desktop-archive-keyring.asc`. One exception applies: repository registration doesn't happen when it was switched off through `CLAUDE_DESKTOP_ADD_REPO`.